**One small refusal in my approvals.yml: can I ignore it?**

*Claude Approvals is complaining about a single line in our policy file. The other rules look fine, so I assume they still apply and I can clean up that line later. Right?*

No. Claude Approvals, the check on GitHub pull requests that reports who still has to approve, doesn't skip the bad line and keep the rest. One refusal makes the whole policy file unusable, and that includes the rules that are written correctly. Treat every refusal message as something to fix. If Approvals reports several refusals for the same file, fix all of them, because any single one that remains leaves the file unusable.